Members of a Claude Team or Enterprise organization don't each have to teach Claude the brand's look. One designer or brand owner does the setup a single time, and from then on the work of everyone in the organization picks up the result. This shared setup is the organization's design system, a beta feature. It requires Design systems to be turned on for the organization first. Publishing and setting the default may also be restricted to certain people by an owner.